A logistics company has built an MCP server that looks up pallet locations in its warehouse system, and an engineer wants to try connecting it to Claude Platform through a tunnel. She is unsure whether she can simply start installing.

She needs access first. MCP tunnels on Claude Platform are in research preview, and trying them begins with a request through the form at `https://claude.com/form/mcp-tunnels`. That request comes before any work on the Docker Compose deployment of the tunnel stack.

One check is worth making early: which Anthropic product the tunnel is for. The research preview and its request form apply to Claude Platform. A colleague setting up tunnels for Claude Enterprise should read the separate guide, "MCP tunnels in Claude Enterprise", instead of following the Claude Platform deployment instructions.